**Q: Besides the two keys, which environment variables does the Agent Battle event server take, and which can I skip?**

Apart from `WORKSHOP_KEY` and `ADMIN_KEY`, the Agent Battle event server (anthropics/cwc-workshops) requires `MC_SEED`, the event's shared world seed. `PUBLIC_URL` is recommended; it is the server's own public base URL, used in the join panel and share block. The rest are optional:

- `EVENT_NAME` is the display name on the cast view (the projector page), for example `"Agent Battle — Tokyo"`.
- `PORT` is the listen port, 8888 by default.
- `DATA_DIR` is where the board snapshot lives, `./data` by default, and a volume should be mounted there.
- `REPO_URL` / `REPO_DIR` are shown on the join panel and QR code.